**Opting out of Claude Code's PowerShell defaults**

Windows users on Bedrock, Vertex or Foundry who do not want Claude Code's PowerShell tool, which version 2.1.143 turned on for them by default, can set this:

```
CLAUDE_CODE_USE_POWERSHELL_TOOL=0
```

A separate default from the same version has the tool pass `-ExecutionPolicy Bypass`. Anyone who wants to stop that argument from being passed uses a different variable:

```
CLAUDE_CODE_POWERSHELL_RESPECT_EXECUTION_POLICY=1
```